**Q: How does Reg Monitor decide what counts as important, and what happens if we set that wrong?**

The deploying team defines it. In Reg Monitor, a Managed Agent template in Anthropic's claude-for-legal repository, the `materiality-filter` worker reads `## Materiality threshold` in the regulatory-legal configuration. It has three tiers: always material, review-worthy and FYI. The README describes the threshold as the team's own calibration, not law.

A bad setting fails in predictable ways. Set too low, it floods the digest. Set too high, it causes the team to miss obligations with deadlines. If it is stale or was tuned for a different risk posture, the triage is stale too. Recheck that the tiers reflect the current risk posture before enabling scheduled runs.